Noor's team describes all its AWS resources declaratively and would rather not add a shell script to the mix for a Claude Code sign-in endpoint. The Claude apps gateway bundle at `examples/gateway/aws` in the `anthropics/claude-code` GitHub repository has a `terraform/` directory that provisions the same ECS Fargate scope as the bundle's `setup.sh` script.

It runs in three stages:

1. Run a targeted apply for the Amazon ECR repository that holds the gateway image.
2. Build the image and push it.
3. Run the full apply.

The scope is the ECS Fargate track, not the Amazon EKS one. The bundle is a working example for customer-managed infrastructure rather than a supported production deployment, so Noor's team reviews and adapts it before relying on it.